**The four string formats in an MCP form**

While building a server for a bike-rental shop, Marcus adds a pickup day, a website link and a phone number to the form it shows customers. For the phone number he types `"format": "phone"` and assumes any label will do.

It won't. In the Model Context Protocol (MCP), specification 2026-07-28, a text field in a form-mode `elicitation/create` request (a server's way to ask the user for non-sensitive input through the client) is a `StringSchema`. Its optional `format` field accepts exactly four values: `"uri"`, `"email"`, `"date"` and `"date-time"`. The pickup day can use `"date"` and the link `"uri"`. Because `format` is optional and none of the four describes a phone number, Marcus omits it there:

```json
{
  "pickupDay": { "type": "string", "format": "date" },
  "website": { "type": "string", "format": "uri" },
  "phone": { "type": "string" }
}
```